At an appliance seller offering financing, a backend developer must make sure that an application is verified, then credit checked, then submitted, never in another order. He also asks where system logins should live. The design described by `/scaffold-commerce-agent`, in the commerce-builder Claude Code plugin from anthropics/commerce-agents, puts both in server code. A flow with a fixed step order (verify, then credit check, then submit) keeps its state in the backend, which refuses an out-of-order call.

For credentials, the interview asks how the backend authenticates to each system: with a service credential, or with a user token that the gateway exchanges. The host resolves the credential from the session, and the backend attaches it server-side. The interview also records whether a principal (the authenticated caller) can be a guest; a guest who signs in starts a new session.